A data-analysis assistant has a query tool whose description lists the tables currently in the database. Someone creates a table during a session, the description regenerates, and the Claude API reports a problem with the replayed reasoning. The developer is puzzled because no tool was added or removed.

The text itself is checked. Under preserved thinking, a replayed `thinking` block verifies only when the conversation before it is unchanged, tool definitions included. Identical names with different description or schema text produce `tool_schema_changed`, kind `tools_changed`. The `prefix_diff.py` diff script prints `tools: X description changed at char N`.

A live listing is one trigger; an embedded date, refreshed token, or version string works the same way. Look for descriptions or schemas built from templates or state. The fix is to freeze each tool's text for the conversation: store the definitions as sent on the first request and replay them afterward.